**A `user.message` event in a thread stream**

`user.message` is an event type that the Claude API's beta Stream Session Thread Events endpoint for Managed Agents can send. This example from a 200 response has four fields: an `id` beginning with `sevt_`, a `content` array of blocks, the `type`, and a `processed_at` timestamp.

```json
{
  "id": "sevt_011CZkZGPp1iBcp4kaQSihUm",
  "content": [
    {
      "text": "Where is my order #1234?",
      "type": "text"
    }
  ],
  "type": "user.message",
  "processed_at": "2026-03-15T10:00:00Z"
}
```